**Decision guide: files, locations and permissions in Claude Code 2.1.284 and 2.1.285**

Where a file lives, and what kind of file it is, can change how Claude Code treats it. Each case below pairs a situation with the choice that fits.

**You have never configured a permission mode.** Expect auto mode. Claude Code 2.1.284 (September 28, 2026) made it the starting mode for interactive terminal and VS Code sessions in that situation, whatever the plan or provider. Leave things alone if auto mode suits you, or set `permissions.defaultMode` to override it.

**Claude needs one file from outside the working directories.** Auto mode asks before such a read. When you want to approve this read only, pick "Yes, but ask again next time", an answer added in 2.1.284. Later outside reads still bring up the prompt.

**The file you want to publish as an artifact is on a network share.** As of 2.1.284, publishing refused `\\host\share` paths and `/net` automounts. The allowed route was a mapped network drive added with `--add-dir`.

**Your repository's REVIEW.md is a symbolic link, or the pull request is very large.** Do not assume that Code Review used the file, since both are examples of cases where it may not be applied. Claude Code 2.1.285 (September 29, 2026) improved the Code Review check run to report when REVIEW.md wasn't applied, so the check run is the place to find out.